# Code review: a shell script that fetches a spend limit increase request

The script under review should read one spend limit increase request from the Claude API, using the beta endpoint Get Spend Limit Increase Request. The submitted version:

```bash
curl https://api.anthropic.com/v1/organizations/spend_limit_increase_requests \
    -H 'anthropic-version: 2026-10-21' \
    -H "Authorization: $ANTHROPIC_API_KEY"
```

**Comment 1: the ID is missing.** Retrieval of a single request uses `GET /v1/organizations/spend_limit_increase_requests/{spend_limit_increase_request_id}`. The string in braces is the endpoint's only path parameter and names the request to return. Append it to the URL.

**Comment 2: the key needs the Bearer prefix.** Anthropic's example call passes the API key as a Bearer token, so the header value should be the word `Bearer`, a space, and then the key.

**Comment 3: the version header is fine.** `anthropic-version` is optional on this endpoint and takes a string. The value `2026-10-21` matches Anthropic's example, so it can stay.

The corrected call:

```bash
curl https://api.anthropic.com/v1/organizations/spend_limit_increase_requests/$SPEND_LIMIT_INCREASE_REQUEST_ID \
    -H 'anthropic-version: 2026-10-21' \
    -H "Authorization: Bearer $ANTHROPIC_API_KEY"
```

**Comment 4: plan for quoted money values.** The author intends to compare spend against the amount in a later step. The response nests those figures in an object called `spend_summary`, and in the example response they are strings: `amount` is `"50000"`, `period_to_date_spend` is `"12050.5"`, and `currency` is `"USD"`. Convert the two strings to numbers first, because a text comparison orders them character by character.